The executive director of a small animal rescue applies for every grant she finds, reasoning that more applications mean more chances. She is exhausted, and her win rate is poor.

The go/no-go reference in the grant-rfp-writer skill, from Anthropic's Small Business plugin, argues against that habit. In its final check, fit and odds, it says to weigh cost to bid, meaning the hours to prepare honestly counted, against the realistic probability of winning. Its claim is that small organizations lose more to over-bidding than to under-bidding, "because every evening spent on a 5% chance is an evening not spent on a 40% one."

Applied to her list, this means estimating both the preparation hours and a realistic chance of winning for each opportunity, then passing on long shots that would take evenings away from the applications she is more likely to win.